Long replies that fail while shorter ones succeed, on a self-hosted Claude Managed Agents server with streaming off, call for longer read timeouts between the server and the model. Increase them on the model gateway and on its proxies too. The target is the server's `limits.model_call_timeout` value, and that is 20 minutes unless it has been changed.